**Closed on day three, and we hadn't answered yet**

*I thought we always got the full week. Why is this Safety Case already closed?*

Look at `status.reason.type` in the case file. In Enterprise Frontier Safeguards (beta), Anthropic can end a Safety Case (its request to investigate a set of messages) before the 7 calendar days run out, and the value for that is `ended_by_anthropic`.

Two other values are listed. `responded` means Anthropic has your response, so check whether a teammate already wrote one. `window_ended` means no valid response arrived within 7 calendar days of `created_at`. You may find no explanation at all, since `status.reason` is `null` in a closed file when Anthropic gave no reason. Anthropic can add values, so your tooling should accept one it hasn't seen.